Colored stickers in a shared document are how a solar-panel quote writer's team tracks its Claude API cost changes, and nobody remembers what orange means. One teammate assumed a change was live when it had never been run.

The report from a Claude API cost-optimization pass (`/claude-api cost-optimize`) uses three fixed status tags, one on every diff under "Proposed changes":

- *applied and measured*: the user approved the measurement runs, so the diff went in and its cost per task and pass rate were checked.
- *proposed*: the runs were not approved, so the diff is written up but not applied.
- *needs an eval*: a tradeoff lever, such as lower `effort` or a different model, still needs a scored test set.

Approval is the condition for the first tag. However promising a diff looks, it is not applied and measured unless the user approved the runs.